Upgrading an executor beyond Claude Opus 4.6, Claude Sonnet 4.6 and Claude Haiku 4.5 rules out both version 4.6 advisors. In the advisor tool (beta, Claude API), the executor performs the task while an advisor model offers a plan. Those three executors are the only ones that accept Claude Opus 4.6 (`claude-opus-4-6`) as advisor. Just two of them, Claude Sonnet 4.6 and Claude Haiku 4.5, accept Claude Sonnet 4.6 (`claude-sonnet-4-6`). An application moving its executor to Claude Haiku 5.5 or Claude Sonnet 5 therefore has to select a different advisor.